# Architecture record: caching in a research agent with many tools

**Context.** The agent runs on the Claude API with dozens of custom tools in strict mode plus web search, a server tool. Its own `cache_control` markers all use a 1-hour TTL.

**Decision 1: defer rarely used tools.** A handful of tools load always and are cached. The rest use `defer_loading`, which excludes them from the system-prompt prefix. When the model locates one through tool search, its definition is added to the conversation history as a `tool_reference` block. The prefix never changes, so each turn keeps the same cache hit.

**Decision 2: keep strict mode on.** For Claude 5.5 and earlier models, deferral and grammar construction are independent. The strict mode grammar is built from every tool in the list, deferred or not, and grammar caching continues to work while tools load dynamically. This record makes that claim for those models only.

**Decision 3: every request carries at least one marker.** With caching enabled, the API places a breakpoint on each server tool result so that subsequent iterations of the agentic loop in the same request read the lengthening prefix from cache. Requests lacking any `cache_control` marker don't receive it, which rules out an "uncached" code path for search-heavy calls.

**Consequence for monitoring.** Writes from that automatic breakpoint show up in the response `usage` as `cache_creation.ephemeral_5m_input_tokens`. Alerts must not treat 5-minute writes as evidence that the 1-hour setting was lost.